Listing, creating, inspecting and deleting apps each have their own operation in the Zoom Marketplace API. To list apps, call `GET /marketplace/apps` (operation ID `ListApps`), and to create apps, call `POST /marketplace/apps` (`CreateApps`). Information about one app comes from `GET /marketplace/apps/{appId}` (`getAppInfo`), while removing it takes `DELETE /marketplace/apps/{appId}` (`deleteApp`). The Zoom plugin for Claude records all four under the App tag in `marketplace-apps.md`, with `https://api.zoom.us/v2` as the base URL.